# Interview questions for a Claude organization administrator, with model answers

These questions test working knowledge of the Claude Admin API, the interface for managing an organization's members, invites, workspaces, and API keys programmatically.

**Two integrations were set up by the same engineer, who has now been removed from the organization. One failed and one didn't. What explains it?**

A likely cause is the key type. An integration that authenticates with the engineer's personal key stops working on removal. One that uses a service account key keeps running after its creator is gone, so long as the service account, a non-human identity with an `svac_...` ID, hasn't been archived.

**You want that second integration's keys to stop as well. Which action does it?**

Archive the service account. Removing the person who created the keys has no such effect. The service-account endpoints accept only an access token with the `org:admin` scope.

**Who can sign in with that scope?**

In a Claude Console organization, a user needs the admin organization role. Members with the `developer` or `billing` role can't obtain the token.

**Does the same sign-in apply to a Claude Enterprise organization?**

It doesn't. A Claude Enterprise organization reaches the Admin API with an Enterprise Admin API key created in claude.ai, which takes the place of both the `org:admin` sign-in and the Console Admin API key.

**With that Enterprise key in hand, can you script the removal of an Enterprise admin?**

No. The Admin API doesn't remove admins from a Claude Enterprise organization. Someone has to do it in claude.ai organization settings (https://claude.ai/admin-settings). A strong candidate also mentions that Claude Console organizations differ: API removal works there with the right credential, though a few organizations get a 400 error with any credential.